The Zoom plugin is a Claude plugin for planning, building and debugging Zoom integrations. It is partner-built and lives under `partner-built/zoom-plugin` in the GitHub repository anthropics/knowledge-work-plugins. Among its skills is virtual-agent, which carries a reference titled "Architecture and Lifecycle" for Zoom Virtual Agent integrations. That reference covers the layers of an integration, the lifecycle steps from provisioning to session end, and notes on naming that has changed across versions.